# Annotated script: each day's busiest identities, oldest day first

This Python script uses the beta Usage and Cost Analytics API to list, for one week, which identities consumed tokens on each day. The SDK sends the beta header and fetches further pages automatically.

```python
import anthropic

client = anthropic.Anthropic()

rows = client.beta.organization.analytics.usage.list(
    starting_at="2026-09-01T00:00:00Z",
    ending_at="2026-09-08T00:00:00Z",
    time_bucket_width="1d",
    group_by=["actor"],
    order_by="time",
    order="asc",
)

for row in rows:
    print(f"{row.starting_at} {row.group.actor}: {row.usage.total_tokens}")
```

**The print line** touches all three parts of a row: the period (`starting_at`, paired with `ending_at`), the dimensions in `group`, and the metrics in `usage`. The cost endpoint names that last part `cost`.

**`group_by=["actor"]`** yields one row per attributed identity per day. Up to four more dimensions could join it before the limit of five. Deleting this line and the bucket width, along with the time ordering, collapses the response to one total for the week.

**`order_by="time"`** works together with `time_bucket_width` to produce a time series. Without it, rows are ranked by a metric over the entire week, largest first, with days interleaved.

**`order="asc"`** starts at the oldest day; omit it and the newest day leads. Within a day, the heaviest identity prints first. On a metric ranking, the same parameter would put the smallest rows at the top.

The output may include an `svac_...` service account that nobody in your organization created. Token usage from some Claude Managed Agents sessions is attributed to an Anthropic-managed service account, which is absent from your own service account list. That usage has `api_key_id: null`.